**Letter to a new teammate: what you code and what the agent decides**

Welcome aboard. You'll be working on our Claude Managed Agents (beta) integration, which uses dynamic workflows. A workflow is something an agent writes itself, and a run of it spreads a many-piece job across a group of agents. Before you open the repository, it helps to know which parts of that feature live in our code.

Our code configures and observes. It sends the `multiagent_20261001` block when it creates the agent, and it handles the `workflow_run.*` events. The SDK has types for both: `BetaManagedAgentsMultiagent20261001Params` describes the block under that same name in Python and in TypeScript, and every `workflow_run.*` event has a type as well. They ship in the SDK release that adds dynamic workflows. Our Python services need 1.13.0 or later.

Starting a run is outside our code. No endpoint or SDK method does it, so don't go looking for one. The agent writes the workflow, and the agent chooses whether to start a run. We influence that choice through the agent's system prompt and through the `user.message` that describes the work, and that message may ask for a run outright.

You may meet a service on an older SDK release where the type checker rejects the block or doesn't recognize the events. Please don't cast either one, and don't add comments that silence the checker. Ask the service's owner to upgrade first. If the owner declines, or no release has the types yet, build the request with cURL or the `ant` CLI and leave a note to upgrade later.